**Q: I've worked with a few Claude plugins already. I remember the Coupler.io one exposing four tools, two of them about data flows. Do I have that correct?**

Yes, the count is four, and two of the names refer to data flows. The Claude marketplace listing for the Coupler.io plugin gives them in this order:

- `get-data`
- `get-schema`
- `list-dataflows`
- `get-dataflow`

The two you remembered are `list-dataflows`, which is plural, and `get-dataflow`, which is singular. The remaining pair is `get-data` and `get-schema`. All four belong to a plugin whose purpose is to connect Claude to a user's Coupler.io data flows for analyzing business data.